C# and Go developers configuring network access for a Claude Managed Agents (beta) environment write `AllowedHosts` and `AllowPackageManagers`, while Java and PHP developers write `allowedHosts` and `allowPackageManagers`. These correspond to `allowed_hosts` and `allow_package_managers` in the Python SDK. The MCP flag differs in all four languages: Go has `AllowMCPServers`, C# has `AllowMcpServers`, PHP has `allowMCPServers` and Java has `allowMcpServers`, each standing for `allow_mcp_servers`.